**How to answer and change permissions for Claude for iOS**

The Claude iOS app asks for a permission only when a specific feature needs it. You can always say no, and the other capabilities remain available to you.

*Responding to a prompt in a conversation*

1. Ask for something that needs protected data, such as "When am I free this week for a 30-minute meeting?"
2. Read the explanation. For features like calendar or location access, Claude asks in context and states why the access is needed.
3. Choose one of three options: **Allow once**, **Always allow** or **Don't allow**.

*Changing Location, Calendar or Reminders access later*

1. Open your device settings and go to Settings > Claude, which lists the available permissions.
2. Tap the permission you want to adjust.
3. Toggle between "While Using App" and "Ask next time," or choose "Never" to remove the permission.

You can make these changes at any time. The location tool is currently unavailable to members of Team and Enterprise plans.

*Changing health access*

Health permissions follow a different path from the others. Health features are in beta, require a Pro, Max or Ultra plan, and are available only in the US.

1. When Claude requests health access, the standard iOS Health permissions screen appears.
2. Pick exactly which data types to share. You might share sleep and steps while withholding weight, for example.
3. To revise your choices at any time, go to Settings > Health > Data Access & Devices > Claude.